Priya joins a team whose shared Claude Code project runs a Bash script before tool calls. It works for her colleagues, but on her new Windows machine the calls are blocked and the error includes `PowerShell started no program`.

The script is attached as a hook, a command that Claude Code runs automatically at a set point. Without Git Bash, a shell-form hook with no `shell` set runs in PowerShell, and PowerShell prints a `command` consisting only of quoted strings instead of running it. A script written for Bash needs Git Bash.

Priya has two routes. If Git Bash is missing, she installs Git for Windows from https://git-scm.com/downloads/win. If Git Bash is installed somewhere Claude Code doesn't find it, she sets `CLAUDE_CODE_GIT_BASH_PATH`. In either case she then starts a new session.